A support operations manager has a refunds specialist with a chirpy character of its own and a list of rules written into its instructions. He asks whether it deserves to stay a separate agent.

The made-up Tamberwick Home support desk in anthropics/single-agent-loop-kit has a close match in its `returns` subagent, and the example's answer key gives it the verdict `fold`, meaning it stops being a separate subagent. The planted evidence: it is a four-step procedure plus a policy over three API calls, it reads little, and its persona, "Remy, the cheerful Returns Concierge", clashes with the brand voice.

The key also flags a gap. The hard limits on returns, 30 days and final sale, are only prompt text. `Backend.create_return` does not enforce them, so the policy sits with the model rather than in the backend.